**Which Claude models can use adaptive thinking on Google-managed Google Cloud?**

On Claude Models on Google Cloud (Google managed), adaptive thinking is available through the Messages API for 17 models. Adaptive thinking is the mode in which Claude determines, request by request, whether to think and for how long. The supported models are:

- **Fable:** Claude Fable 5.2, Fable 5.1 and Fable 5
- **Mythos:** Claude Mythos 5.2, Mythos 5.1 and Mythos 5
- **Opus:** Claude Opus 5.6, Opus 5.5, Opus 5, Opus 4.8, Opus 4.7 and Opus 4.6
- **Sonnet:** Claude Sonnet 5.6, Sonnet 5.5, Sonnet 5 and Sonnet 4.6
- **Haiku:** Claude Haiku 5.5

Where a model has it off by default, set `thinking` to `{"type": "adaptive"}` in the request.